`qa_historical_equity_price` and `qa_macroeconomic` belong to the Quantitative Analytics category (`~~qa`) of LSEG's LFA MCP Server. The first returns historical equity prices with OHLCV (open, high, low, close, volume), total returns and beta. The second is a database of macroeconomic indicators: it is searched by mnemonic or description, and it retrieves either the latest values or a time series.